**Q: If I edit the agent file in the OpenShell quickstart and rerun `ant apply`, I'll end up with a duplicate agent, won't I?**

No, you get a new version of the same agent. In the anthropics/claude-quickstarts OpenShell demo, `ant apply` reads the agent from `agents/openshell-demo.md`, where the frontmatter is the configuration and the prose is the system prompt, and the environment from `environments/self-hosted.yaml`. It shows the plan, creates both once you approve, and records their IDs in `claude-lock.json`. That lockfile remembers which resources the files became, so a later run updates the existing agent.

The quickstarts repository ignores `claude-lock.json`, since every reader creates their own resources. In your own project, commit it.